**`mcp_toolset` in a subagent definition (Python)**

An `mcp_toolset` entry in `tools` refers, through `mcp_server_name`, to a server declared in the same agent's `mcp_servers`. Putting both in a subagent's definition gives that subagent its own MCP server in Claude Managed Agents (beta):

```python
research_agent = client.beta.agents.create(
    name="researcher",
    model="claude-haiku-5-5",
    mcp_servers=[
        {"type": "url", "name": "github", "url": "https://api.githubcopilot.com/mcp/"},
    ],
    tools=[{"type": "mcp_toolset", "mcp_server_name": "github"}],
)
```

The lead agent's `client.beta.agents.create` call then lists the subagent with this argument, whose `multiagent_20261001` type isn't available on Amazon Bedrock:

```python
multiagent={
    "type": "multiagent_20261001",
    "subagents": {
        "type": "enabled",
        "predefined_agents": [{"type": "agent", "id": research_agent.id}],
    },
}
```